**`tool_use_limit_reached_error`: what it reports**

In the Claude API's beta Managed Agents sessions, `tool_use_limit_reached_error` is a `session.error` type meaning that the turn stopped at a limit on tool use. No request failed. Two such limits exist, and the error's `message` field states which one applied. One of them caps tool-use rounds. A round consists of one model response that calls tools together with the running of those tools. The other concerns repeated model responses that are cut off before a tool call is complete.